**Q: I keep seeing "Skills" mentioned alongside Claude. What are they, exactly?**

Skills are custom instructions that extend Claude's capabilities for specific tasks or domains. That definition comes from Anthropic's guide "How to create Skills: Key steps, limitations, and examples," published on November 19, 2025. You create a skill by writing a file named SKILL.md, and the guide describes doing so as teaching Claude how to handle specific scenarios more effectively. The stated aim is to turn Claude from a general-purpose assistant into a specialized expert for your particular workflows. The guide's examples include a skill for manipulating PDFs, a skill for financial analysis and a skill for reviewing NDAs.